Jack Stettner of Ambral advised founders using Claude Code to be deliberate about context management. "Context is critical. When I've seen output that was unexpected or low quality, it's generally due to a contradiction that I have in a prompt somewhere," he said in Anthropic's November 2025 article on YC startups. He singled out two choices for care: what information goes into a system prompt, and when to start a new conversation, so that the context does not become clouded.